# Review comments: hook settings for a team using Code Mode

These comments cover a change to a team's Claude Code hook configuration. The team uses auto mode with Code Mode, the experimental feature in which Claude writes JavaScript that makes tool calls.

**1. The guard hook has the wrong `onFailure` value.** The change puts this on a `command` `PreToolUse` hook meant to stop unwanted calls:

```json
"onFailure": "continue"
```

On v2.1.329 or later, `"continue"` passes a call from code to permission checks whether the hook times out or fails some other way. The stated goal is to stop the call whenever the hook fails, so use this:

```json
"onFailure": "block"
```

With `"block"`, the call is refused in both cases. Keep the hook as a `command` or `http` hook for this purpose.

**2. Only one copy was edited.** This hook is defined in two settings files. When several settings files contain the hook, each must carry the same `onFailure` value, so change the second file too.

**3. Expect extra prompts from the `REPL` entries.** The change adds an `ask` rule and a `PreToolUse` hook on `REPL`, a tool that Code Mode needs. In auto mode, approving code because of either one can lead to permission prompts for tool calls inside that code, and for calls in earlier code that is still running. Tell the team about this.

**4. The `UserPromptSubmit` hook needs an exception on older installs.** Teammates who stay below v2.1.328 will have code output delivered to this hook as a prompt, where it can be blocked. For them, change the hook so that it doesn't block when the `source` value in its input is `poll_event`.